**Q: I manage a support team. How does Coinbase's Claude tool help the human agents, as opposed to the customers?**

Coinbase built an agent assist tool on Claude for its human support agents. According to Anthropic's case study, it helps them draft responses, explain procedures and access relevant information. Varsha Mahadevan, Senior Engineering Manager at Coinbase, pointed to the work saved on languages: "It's highly efficient to not spend time or effort refining responses in multiple languages for the customer." The agent assist tool is one of three key systems into which Coinbase integrated Claude, along with the customer support chatbot and the help center search.